# Removing a pending organization invite with the Claude API

An invite that has not yet been resolved is pending, and the Claude API offers one operation for deleting it: Delete Invite. The endpoint belongs to the beta organization part of the Claude API reference, and its route is `DELETE /v1/organizations/invites/{invite_id}`. Its job is narrow: it deletes a pending invite.

The route has a single variable part. `invite_id` is a path parameter of type string, and it holds the ID of the Invite to be deleted. An ID looks like `invite_015gWxCN9Hfg2QhZwTK7Mdeu`, so the full URL for that invite would be `https://api.anthropic.com/v1/organizations/invites/invite_015gWxCN9Hfg2QhZwTK7Mdeu`, called with the HTTP method DELETE.

When the deletion succeeds, the API replies with a small object made of three fields:

- `type` names the kind of object that was deleted. For Invites its value never varies: it is always `"invite_deleted"`.
- `invite_id` is a string carrying the invite's ID.
- `id` is also a string holding the ID of the Invite, but it is deprecated.

A program that reads this object can compare `type` with `"invite_deleted"` to confirm what it received, and it should take the identifier from `invite_id` rather than from the deprecated field.